**One of my custom tools seems to be failing under the Managed Agents session tool runner. Where would I see which one?**

Loop over the runner itself. The object returned by `client.beta.sessions.events.toolRunner(...)` in the Claude TypeScript SDK is an async iterable that yields tool calls, and each call carries a `name` and an `isError` flag:

```typescript
async function runTools() {
  for await (const call of runner) if (call.isError) console.error(`${call.name} failed`);
}
```

A failure in a tool called `run_tests` would log `run_tests failed`. Keep in mind that this iteration gives you tool calls only. The agent's messages don't come through the runner, so run `runTools()` alongside your own loop over the session's event stream.